A Claude artifact, such as a deck or doc that Claude builds beside the chat, gets a better first version when the request carries context. One way is to name the audience and the purpose: "This is for my leadership team, who will use it to set next quarter's budget." Another is to attach an example the user likes, whether a deck, a doc or a screenshot, and say what to take from it: "Match the structure of this deck, not its colors."